Before drafting an idea for the Model Context Protocol (MCP), a startup engineer wants to budget his time. He has heard that proposals need executable tests to be finalized and assumes the rule covers every proposal, whatever it changes.

The rule is narrower. The conformance test requirement in SEP-2484 (created 2026-03-27) applies only to Standards Track SEPs, one type of MCP proposal, that introduce or modify observable protocol behavior. That means behavior a conformant peer can detect, whether in messages on the wire or in transport or process side effects.

He can ask two questions. Is the proposal Standards Track? Could a conformant peer detect what it adds or changes? If both answers are yes, he should plan for a conformance scenario and a traceability file before `Final`. If either answer is no, the SEP-2484 requirement doesn't apply.